`anthropic_beta_memory_store`, the Anthropic Terraform provider's resource for a workspace-scoped container of agent memories, has four optional arguments and four read-only attributes. The optional arguments are `betas`, `deletion_protection`, `description` and `metadata`. The read-only attributes are `archived_at`, `created_at`, `id` and `updated_at`. Alongside these eight, the schema has one required argument, `name`.